**Where to look in anthropics/claude-code-playground for a Claude Code setup**

The `claude-code/` directory of the GitHub repository anthropics/claude-code-playground is sorted by kind of setup, so the question being asked decides which subdirectory to open.

*How has someone written a `settings.json`?* Open `claude-code/settings/`. It collects example files and fragments that deal with model and tool preferences, hook registration, environment and permissions.

*Why does an example set things the way it does?* Read the README in that example's folder. Under `claude-code/settings/`, no two examples share a folder, and each one's README, built on the repository's `_template/README.md`, gives the explanation of its choices.

*What does a hook example look like?* Those are kept in `hooks/`, while hook registration is one of the topics of the `settings.json` examples.

*How do people write `CLAUDE.md`?* The `claude-md/` subdirectory has real `CLAUDE.md` files with commentary.

*How do the pieces fit together?* End-to-end personal setups that combine hooks, `CLAUDE.md` files and settings are in `workflows/`.

*Can Claude Code's behavior or interface be changed?* The `mods/` subdirectory holds mods, which are plugins that change what Claude Code does or draw their own UI.

*What is the complete reference for settings?* That is outside the repository, in the Claude Code settings documentation at https://docs.claude.com/en/docs/claude-code/settings.

One caution holds whichever subdirectory is chosen, `settings/` included. The contents are personal setups from people on the team, shared as-is, and the repository states that they are not recommendations.